**Commercial Counsel plugin with a CLM connected**

The Commercial Counsel plugin (`commercial-legal`) in Anthropic's claude-for-legal repository gains three abilities once a contract lifecycle management (CLM) system is connected. Its reviews check for prior agreements with the same counterparty. It can bulk-load the renewal register, the plugin's list of cancel-by deadlines. It can also create records with review memos attached. Ironclad is the contract lifecycle management connector that the plugin ships with in `.mcp.json`.